**CLAUDE.md**

CLAUDE.md is a markdown file of persistent instructions that you write for Claude in Claude Code. It loads at the start of every session as a user message placed after the system prompt. Project conventions, architecture notes, and "always do X" rules belong in it. A CLAUDE.md at the project root survives compaction, the summarization of a long conversation, and Claude Code re-reads it fresh from disk afterward.